`agent_identity.key_secret` (`CMA_AGENT_IDENTITY__KEY_SECRET`) names the secret in your secret manager that holds the PEM private key with which a self-hosted Claude Managed Agents server signs agent tokens. Write the name without `secret_store.prefix`, the string that starts the name of every secret the server creates. The file-based alternative is `agent_identity.key_file` (`CMA_AGENT_IDENTITY__KEY_FILE`), which takes the path of the PEM private key. These two and `kms_key` exclude one another, so set exactly one.